A veterinary clinic wants two chores automated with Claude. Reordering vaccines happens on a distributor's website. Updating appointment records happens in an old Windows program that offers no API. The developer hoped to cover both with one tool.

On Claude Platform, the right GUI tool depends on where the work takes place. The vaccine order never leaves a web browser, so the browser use tool is the closer fit:

```json
{ "tools": [{ "type": "browser_toolset_20260801" }] }
```

The appointment program is out of reach for narrower tools, which is the case the computer use tool exists for:

```json
{ "tools": [{ "type": "computer_toolset_20260801" }] }
```

Besides legacy software lacking an API, computer use suits visual verification steps and workflows that cross several desktop apps. It is also the slowest option, so the web chore should stay on browser use.